**We're an AWS shop. I keep seeing "Amazon Bedrock" and "Claude Platform on AWS". Aren't those just two names for one thing?**

They are two separate ways to use Claude on AWS, and they differ in who operates them. Amazon Bedrock is run by AWS, and it sits inside the AWS security boundary. Claude Platform on AWS is run by Anthropic, and its billing goes through AWS Marketplace.

What the two have in common is that you keep the account and billing you already have. To choose, ask which operator you want. Pick Amazon Bedrock for a service that AWS operates within its own security boundary. Pick Claude Platform on AWS for an Anthropic-operated service that you pay for through AWS Marketplace.